**Q: I've graduated and I'm studying for the bar. Will the law-student plugin make me build a study schedule before I get any practice questions?**

No. For a student in bar prep mode, the cold-start-interview skill of the law-student plugin in Anthropic's claude-for-legal repository tells Claude to jump straight into questions after setup. You count as being in that mode if your role is "Law student studying for bar," or if you said you're prepping for a bar exam. The opener is: "What's the MBE subject you're most worried about? Let's drill that." If your learning style is drill-me, where Claude asks and pushes back without giving answers, it poses a first question on that subject and adds, "Don't look it up."